Suppose you want token totals per API key, including requests that are attributed to a user or service account rather than to the key itself. Grouping by `actor` won't give that, because a user or service account takes priority over the key. The Claude API's Get Token Usage By Dimension endpoint (beta) has a separate dimension for the authenticating key, reported as a tagged key ID and left null where no key authenticated the usage. That dimension is `api_key_id`:

```
GET /v1/organizations/analytics/usage?starting_at=2026-03-01T00:00:00Z&group_by[]=api_key_id
```